**`hmac.compare_digest` accepts strings, so can't I skip the encoding step when checking Inference hooks signatures in Python?**

Compare bytes instead, because `hmac.compare_digest` raises on `str` input that contains non-ASCII characters. The standard library covers the whole check for a Claude Enterprise organization's AI security server. Here `key` is the base64-decoded secret after `whsec_`, `body` is the raw request bytes, and `message_id`, `timestamp` and `signatures` hold the `webhook-id`, `webhook-timestamp` and `webhook-signature` headers:

```python
payload = f"{message_id}.{timestamp}.".encode() + body
expected = b"v1," + base64.b64encode(
    hmac.new(key, payload, hashlib.sha256).digest()
)
return any(
    hmac.compare_digest(expected, candidate.encode())
    for candidate in signatures.split()
)
```

Any language whose standard library has HMAC needs no extra package either. If you prefer one, the Standard Webhooks project publishes verification libraries for most languages.